Two administrators at a retail company each put a ceiling on how much effort Claude Code may spend. Head office set a high ceiling from claude.ai, and the support-tools group set a lower one in a file on its machines. Grace, a developer in that group, wants to know which one binds her and whether she can lift it.

The setting is `maxEffortLevel`. Claude Code reads it from every admin source, meaning remote settings, MDM or OS-level policies, and managed settings files, and the lowest cap applies. The file's lower cap wins for Grace even though remote settings outrank the file.

She can tighten the cap: if she sets a lower one in her own settings or with `--settings`, Claude Code applies that one. No source can raise the cap, so lifting it means changing the source that holds the lowest value. This requires Claude Code v2.1.267 or later.